`claude --resume`, `claude --continue` and `/resume` each reconnect Claude Code to an MCP task, a long job that a Model Context Protocol server runs itself, when you use them interactively to return to the session that has the task. That session must not be running in the background. Claude Code starts following the task again once the server connects. If the task finished while you were away and the server still knows it, Claude gets the result. Leave the server's name and connection settings as they were.